# Checking several providers before a rollout

Nadia is a consultant whose clients reach Claude through different providers. Each client wants Claude to edit code on a remote server, and she needs to know whose login method will carry over.

SSH remote sessions in Claude Desktop on third-party (3P), version 1.40609.0 or later, run the Claude Code engine on an SSH host, and the credential kinds that work there depend on the provider. A credential helper works with every provider. These four also accept:

| Provider | Other kinds that work on a remote host |
| - | - |
| LLM gateway | Static API key, single sign-on |
| Claude API | Static API key, Sign in with Claude Console |
| Microsoft Foundry | API key, in-app Entra ID sign-in |
| Amazon Bedrock Mantle | Bearer token |

The AWS and Google providers refuse some kinds. When the configured credential is a refused kind, the session fails at session start unless a launcher starts Claude Code.